**Q: I'm modelling Claude API organization invites as either "pending" or "accepted". Am I missing any states?**

You are missing two. The `status` field of an `OrganizationInvite` object, which is what `POST /v1/organizations/invites` returns, has four possible values: `accepted`, `deleted`, `expired` and `pending`. Your model needs `deleted` and `expired` as well.

The object's timestamps sit alongside the status. `invited_at` says when the invite was created, `expires_at` says when it expires, and `accepted_at` says when it was accepted or is null. All three use RFC 3339 datetime strings.

The `pending` state matters when you send more invites. A pending invite for an address makes a new request for that address fail with 400 `invite_already_exists`, and pending invites count toward the organization's member limit.